`location` is the cell field in the tabular-review skill (corporate-legal plugin, Anthropic's claude-for-legal repository) that says where a supporting quote lives in the reviewed document. The skill requires it to be a section number, heading or page reference that the reviewer can navigate to. It must be specific enough for the normalization pass, the later check of the completed table, to re-open the document and re-read the same span.